The cost-margin and mechanism gates work as a pair in an eval-driven cost-reduction search for a Claude-powered app: the first demands a saving beyond a registered margin, and the second demands that the predicted cause shows in the measurements. Satisfying one does not offset missing the other. The right mechanism with a cost tie is rejected as an edit that didn't bite, and a cost win with the wrong mechanism is rejected too. The quality-band gate must also pass.